**Q: When we offboard someone and their account is deleted, their details vanish from Security posture activities in the Compliance API, don't they?**

They stay. When a person makes, changes or clears an attestation (a recorded statement about a control on the claude.ai Security posture page), the Activity Feed activity stores four values: their user ID, the email address they had at that time, and the IP address and user agent of the request.

Leaving the organization doesn't hide those values, and neither does deleting the account. Any key that covers the organization and holds `read:compliance_activities` or `read:org_audit` can go on reading them.

All four are personal data, so tell the people who attest before you collect these activities.